The get-started skill belongs to the Fragua Data Spain plugin in the Claude marketplace, where it is one of two included skills. It explains how to ask Fragua Data Spain for three kinds of information: Spanish real estate market data, listings and demographics. The plugin itself provides Spanish real estate insights from Fragua by Atlas Real Estate Analytics.